Some checks in Tomás's plugin are easy to script, but one is a judgment he can only describe in a sentence. The freelance developer wonders whether a Claude Code plugin lets him write both kinds.

The advanced example in the plugin-structure skill (plugin-dev plugin, Anthropic's claude-plugins-official repository) uses both in its `hooks/hooks.json`. A hook with `"type": "command"` has a `command` field that runs a shell script. A hook with `"type": "prompt"` has a `prompt` field holding evaluation instructions in plain language. Each hook in the file also carries its own `timeout` value.

```json
{
  "type": "command",
  "command": "bash ${CLAUDE_PLUGIN_ROOT}/hooks/scripts/security/scan-secrets.sh",
  "timeout": 30
}
```

```json
{
  "type": "prompt",
  "prompt": "Evaluate if this bash command is safe for production environment. Check for destructive operations, missing safeguards, and potential security issues. Commands should be idempotent and reversible.",
  "timeout": 20
}
```

Tomás's scripted checks fit the first shape and his judgment call fits the second.